**Should I rename my `developer` messages to `system` before trying Claude? I figured `developer` was an OpenAI-only role.**

Renaming isn't necessary. When an OpenAI SDK client calls the Claude API through Anthropic's compatibility layer, both roles are accepted and handled the same way. A `developer` message has its `content` fully supported, exactly as a `system` message does, and the `name` field is ignored on both.

The shared treatment includes position. Messages of either role are hoisted, meaning they are moved to the beginning of the conversation and become part of the initial system message. Choosing one role over the other therefore won't keep an instruction at the point in the chat where you placed it.